`error CS1061: 'X' does not contain a definition for 'Y'` is what the C# compiler prints when code written against the Claude API C# SDK refers to a member `Y` that type `X` does not have. The message identifies the wrong name within a few seconds. For that reason a developer who is unsure of a property can put a best guess into `Program.cs` and compile, which settles the question sooner than a reflection probe, a throwaway program that dumps the SDK's members.

```text
error CS1061: 'X' does not contain a definition for 'Y'
```